A grant writer's developer, Hana, has an agent that must go through a large folder of past project reports before drafting an application. All of that raw text lands in the same context that the agent later uses for writing, and she wants the drafting step to see only the findings.

A coordinator setup in Claude Managed Agents suits this. A coordinator is an agent that delegates to subagents, and each subagent runs in its own context. Whatever a subagent reads remains there instead of in the coordinator's context; the coordinator receives the report that the subagent sends back with `send_to_parent`.

Hana defines a reader agent with access to the reports and adds its ID to the coordinator's `multiagent` roster with `"type": "coordinator"`. The returned report appears on the session stream as an `agent.thread_message_received` event. The `multiagent` config and these event types are part of the Managed Agents beta (`managed-agents-2026-04-01`).